A systems integrator sits down at a client's site, opens Claude Code, and realizes it has no link yet to the server holding the plant's recorded measurements. On another day the link might exist but refuse to work.

Both cases belong to the connect skill in the Timebase Historian plugin. Timebase Historian is a time series historian for industrial data, and Claude Code reaches it through a Timebase Historian MCP server. The connect skill has two jobs: it connects Claude Code to that MCP server, or it fixes a connection that is not working.

The plugin's description says to use connect when the user wants to add, set up or sign in to the Historian from Claude Code. The integrator's first visit is a setup request, and a broken link on a later visit is a repair request handled by the same skill.